The content retention policy of an organization governs how long chat, file, and project content is kept. It follows the retention rules configured for that organization and is indefinite by default, although a user can delete content sooner. The policy has no effect on the Activity Feed in Anthropic's Compliance API, the log of who did what and when. That feed retains 6 years of organization activity on its own schedule, independent of the content rules.